The `anthropic-efs-` prefix triggers a refusal in the bucket policy of an Enterprise Frontier Safeguards (EFS, in beta) customer-owned storage bucket on Amazon S3. Any IAM role whose name starts with it is turned away, apart from the roles belonging to that same setup. Leave the string out of both the names and the paths of your own roles. The rule reaches the role that deploys the CloudFormation or Terraform setup file, too.